A scan at level AAA for WCAG 2.2 problems, returning a score, gate level, POUR principles, standards and findings, is available in the Accessfy Accessibility Checker plugin from the Claude marketplace. The target may be either a web page or an HTML file, and Accessfy performs the check. The slash command that does this is:

```
/audit
```